Tracking ID 11126536 identifies a known Microsoft issue in which the Microsoft 365 Admin Center's Integrated apps page ignores admin roles activated through Microsoft Entra Privileged Identity Management, or PIM. An admin account holding the needed role as a permanently active assignment, not a PIM-eligible one, gets past the problem. Self-installation by individual users also remains possible. Organizations that manage admin roles with PIM meet this failure when they deploy Claude for Excel, the Claude add-in for Excel.